**Where the MCP tunnel client gets its settings**

The tunnel client in a Claude Enterprise MCP tunnel's reference Docker Compose stack reaches the proxy at `http://mcp-proxy:8080`, which `proxy.url` sets alongside `proxy.allow_non_loopback: true`. It finds its connect token at `/etc/tunnel-client/connect-token` through `relay.token_file`, and its `drain_timeout` is `60s`. Under `servers`, each route has an entry such as `- name: docs`. For `relay.tunnel_id`, the value stays as the literal text `${TUNNEL_ID}`. The file that holds these values is `config/tunnel-client.yaml`. It and the proxy config both receive mode 644 when you run `chmod 644 config/*.yaml` in the deployment directory.